# Four mistakes administrators make with Inference hooks label checks

In Claude Enterprise organizations, Inference hooks can send uploads to an AI security server for a verdict. With file checks (beta), each file frame reports a Microsoft Purview sensitivity label answer in `file.sensitivity_labels.type`.

**Mistake 1: stopping at Send file content.** That switch is off by default, which keeps file frames free of the file's bytes and text. Extracted text can still arrive in prompt frames. Keeping it away requires turning off **Check prompts and tool calls** too, which starts on. Weigh the loss first: members' prompts, tool calls and text that an app puts in a message no longer reach the server, so it can't inspect them. HIPAA-ready Enterprise plans and a few other organization types can't use the file settings or turn that switch off.

**Mistake 2: treating a deny on `unreadable` as an encryption filter.** Encrypted uploads split across answers. A PDF that opens with no password normally reports `found`, and an encrypted ZIP file normally reports `not_applicable`. Both miss a rule aimed at `unreadable`.

**Mistake 3: assuming `not_checked` has a safe default.** The answer appears when Anthropic skipped the label read or the read never completed. Reads can be slow or fail, Anthropic can pause them because they are part of the beta, and a file can be crafted to make the read fail. Allowing `not_checked` lets a labeled file through in each case. Denying it sometimes refuses harmless files.

**Mistake 4: taking logged denies as blocked requests.** Look at the settings page before drawing that conclusion. If the **Shadow mode — not blocking** badge is showing, shadow mode is active: the server is producing verdicts, and its denies aren't stopping requests.